**Enabling Claude's extended thinking on a new task**

Extended thinking, which lets Claude reason before it answers, calls for two steps each time it is enabled on a new task. Read the reasoning content on a few representative requests, and re-run evaluations before deciding that the setting stays. Every thinking token is paid for, so the question is whether the answer is better than the one produced without thinking. Evaluations are the judge of that, and seeing reasoning text appear in an Amazon Bedrock response is no substitute for them.